A developer who wants to search ThoughtSpot's documentation from Claude, whether the question concerns the Visual Embed SDK, the REST API v2 or the developer guides, can find a plugin for that purpose in the Claude marketplace. It is called ThoughtSpot Spottercode, and its marketplace page carries an "Add to Claude" link for adding it.